Frontend Design, a plugin in the Claude marketplace, sets up a design framework before coding starts. Its listing says the framework rests on identifying three things: the purpose of the interface, its audience, and a specific aesthetic direction. The directions given as examples are brutalist, maximalist, retro-futuristic, luxury and playful, and the list is left open with an "etc."